A changed assumption in a spreadsheet often affects a chart in a presentation and a figure in a memo. To have that change carry through automatically, a user keeps the Excel spreadsheet, the PowerPoint deck and the Word memo open side by side. Adjusting the assumption in Excel then updates both the PowerPoint chart and the number in Word. This ability to work across open files is a feature of Anthropic's Claude for Microsoft 365.